Where do requests point when a Swift developer sets no address for Claude in Apple's Foundation Models framework? They use `https://api.anthropic.com`, the default value of `baseURL`. That parameter sits beside `timeout` and `serverTools` (for server-side tools) as additions to the basic pair, `name` and `auth`. All five belong to the initializer of `ClaudeLanguageModel`, the type that acts as the entry point of the beta package Claude for Foundation Models.